**Review comments: a retry wrapper that hides axt-verify failures**

This Bash wrapper calls `axt-verify`, Anthropic's verifier for the beta Access Transparency transparency log on Claude Platform:

```bash
for attempt in 1 2 3; do
  axt-verify --org "$ORG" --state "$STATE" run > /dev/null && break
  rm -f "$STATE"
done
```

**Blocking: retrying and deleting state.** Exit status `1` is a verification failure, to be handled as a security finding rather than a transient error. The state file and output must be kept and reported to the Anthropic account representative or Anthropic support. The one thing to rule out first is an outdated release: if every new event fails because its inclusion proof does not reproduce the signed root hash, check whether the release rebuilds the log's newest leaf version.

**Blocking: discarding output.** The report holds the origin, the verified checkpoint's tree size and root hash, the starting tree size of the append-only check, and event counts by outcome. Status `0` still allows Not logged events, those served without `transparency_log_leaf_index`. Such events are expected only outside enrollment or from before the log was created. One dated after creation during an enrolled period needs review, and the exit status will not flag it. For machine parsing, `--json` emits one JSON object per line.

**Answer to the author's question.** No flag or file supplies the credential. The tool reads the Compliance Access Key only from `ANTHROPIC_COMPLIANCE_ACCESS_KEY`.

Suggested version:

```bash
export ANTHROPIC_COMPLIANCE_ACCESS_KEY="<your Compliance Access Key>"
axt-verify --org "$ORG" --state "$STATE" run >> "$REPORT" 2>&1
status=$?
if [ "$status" -eq 1 ]; then
  echo "verification failure: keep $STATE and $REPORT" >&2
fi
exit "$status"
```